**I opened the Verification Portal and can't find the Platform Zero Data Retention terms anywhere. What now?**

Ask your Anthropic account team before you continue. The terms are normally accepted under **Programs** in the Verification Portal, and missing terms are a case to raise with the account team.

One platform has a possible extra step. On Claude Models on Google Cloud (Google managed), you might first need to link a project for **Customer use**. Don't pick the project on your own. Ask the account team which project to link, and read up on how to keep zero data retention (ZDR) off a Google Cloud project.